A setup token for an MCP tunnel in Claude Enterprise lets the setup component of the tunnel stack add, view, and revoke the tunnel's certificate authorities (CAs). Its lifetime is either 1 or 7 days, as selected by the Owner who creates it in claude.ai. Once the install is running, the token is not needed, and an Owner revokes it after setup.